**Locating the words of a text box in slide XML**

The visible words of a PowerPoint text box sit in `<a:t>`, inside a run (`<a:r>`) beside properties like `<a:rPr lang="en-US" sz="1400" dirty="0"/>`. Runs form paragraphs (`<a:p>`), which the pitch-deck skill of the Pitch Agent plugin (anthropics/financial-services) places in `<p:txBody>` after `<a:bodyPr wrap="square" rtlCol="0"><a:spAutoFit/></a:bodyPr>` and `<a:lstStyle/>`. The enclosing shape is an unfilled rectangle, using `<a:noFill/>` and `prst="rect"`. One attribute identifies that shape as a text box, and it is `txBox="1"` on `<p:cNvSpPr>`:

```xml
<p:nvSpPr>
  <p:cNvPr id="5" name="TextBox 4"/>
  <p:cNvSpPr txBox="1"/>
  <p:nvPr/>
</p:nvSpPr>
```